**I run an agent with tools and thinking on the Claude API. At what point does the thinking get cached, and does interleaved thinking change the picture?**

In a tool loop, caching happens when you send the request that carries the tool results. The conversation history is cached then, and the thinking blocks in that history are part of it.

Interleaved thinking, which places thinking blocks between tool calls, raises the stakes of losing blocks: a strip or a drop can invalidate more of the cache. A strip happens on models like Claude Haiku 4.5, which by default remove earlier thinking once you send a user message that isn't a tool result. A drop can follow a model switch or an edit to the history.